**How the Server Card section treats a missing card**

The **Server Card** section in the MCP Inspector web client's **Connection Info** distinguishes an absent card from a broken one. A Server Card, the static JSON description of a remote MCP server, is optional. So a response of `400`, `404`, `405`, `406` or `410` means that the server publishes no card, and the Inspector shows this neutrally, never as a warning. Any other status appears as an error, and so does a card that fails validation. The behavior applies to Streamable HTTP and SSE connections in Inspector 2.21.0 and later.